The timeline in a warranty-claims agent looks scrambled. Its front end collects all answer text first and appends the model's working notes underneath, with a few blank rows mixed in. The developer has already set `display` in the thinking configuration on Claude Sonnet 5.6, so the notes do arrive.

The recommended rendering for Messages API responses is a single pass: show `text` blocks and non-empty `thinking` blocks in the order that they arrive. Keeping arrival order fixes the scrambled sequence, and skipping empty `thinking` blocks removes the blank rows. Empty blocks are skipped on screen only, since tool-use loops still pass every `thinking` block back unchanged.

The prompt offers a second lever. The developer can also ask Claude Sonnet 5.6 for progress updates there, alongside a `display` value of `"summarized"` or `"updates"` (the latter requires the `thinking-display-updates-2026-08-18` beta header).